The practice profile of Anthropic's `corporate-legal` plugin is the file at `~/.claude/plugins/config/claude-for-legal/corporate-legal/CLAUDE.md`, written by the cold-start interview. It is not static: it improves as the plugin is used. When an output relied on a default that should be tuned, the skill says so. The user can then change the profile in three ways: re-run setup, edit the file directly, or tell a skill to record a new position.

```
/corporate-legal:cold-start-interview
```